**First suspect when a cluster workload is turned away**

Among EKS-side causes of a rejected Claude API Workload Identity Federation exchange, one leads the list: the pod presented a token intended for a different recipient than the federation rule expects. A token names its intended recipient in the audience claim, `aud`. For the Anthropic exchange, the pod has to project its Kubernetes service-account token with `audience: https://api.anthropic.com`. The default value `sts.amazonaws.com`, used by IAM roles for service accounts (IRSA), belongs to AWS API calls and should not be used here.